The Claude Compliance API's local session endpoints, available to Claude Enterprise organizations, return sessions that run on users' machines along with each session's `tags` object (user-set labels such as a cost code). When the API can't read the tags for one session, the whole request returns a 503 error. The correct handling is to retry the request with backoff.